**Two settings named `allowed_hostnames`: a comparison for self-hosted Claude Managed Agents**

A self-hosted Claude Managed Agents server has one hostname list for sandbox traffic through the egress gateway and another for MCP servers. Both take exact hostnames, but they govern different connections and read ports differently.

| | `egress.allowed_hostnames` | `mcp.allowed_hostnames` |
| --- | --- | --- |
| Who connects | Sandboxes, through the egress gateway | The server itself |
| What is listed | Public hostnames | Hostnames of MCP servers |
| Entry with no port | Port 443 for `https` URLs, port 80 for `http` URLs | Every port |
| Entry with a port | That port alone | One `host:port` entry for each port |
| Environment variable | `CMA_EGRESS__ALLOWED_HOSTNAMES` | `CMA_MCP__ALLOWED_HOSTNAMES` |

The bare entry is where the two diverge most. In the egress list, `api.example.com` opens two standard ports, and reaching port 8443 takes `api.example.com:8443`. In the MCP list, a bare host opens all of its ports.

Each list can also stop the server from starting. The egress list depends on `egress.gateway_enabled`, the switch that makes the server work with the gateway and accept vault credentials of type `environment_variable`. That switch defaults to `false`, and the server won't start if another `egress.*` setting is present without `egress.gateway_enabled: true`. The MCP list blocks startup when one host appears both alone and with a port. Leaving the MCP list out altogether means that the server connects to no MCP server.

Private addresses have a companion setting on the MCP side. `mcp.private_hostnames` names the hosts from `mcp.allowed_hostnames` that can resolve to a private address. It has no default and no environment variable, so it goes in the YAML settings file.